`execute` is the method to override for before and after hooks on a driver for the beta browser toolset in the Anthropic Python and TypeScript SDKs. The override calls the parent's `execute`. Whatever precedes that call can change the input, and whatever follows receives the result and can change it. In Python, with `MyBrowser` as your driver class:

```python
class TracedBrowser(MyBrowser):
    def execute(self, context, name, input):
        # before: can change input
        result = super().execute(context, name, input)
        # after: can change result
        return result
```